Pausing a headless Claude Code session at a tool call, then having the hook look at that call again later, became possible on April 1, 2026 with version 2.1.89. Resuming through `-p --resume` triggers the re-evaluation. The mechanism is a permission decision available to `PreToolUse` hooks, named `"defer"`.